# Decision guide: where to ask Claude Tag when another channel is involved

A Claude Tag session works in the Slack conversation where it was asked, and it can also reach other public channels that Claude has joined. The starting point determines what is possible.

**You want Claude to post, reply, or react elsewhere.** Ask from a public channel. It is the only starting point that allows all three. A request like "post a summary of this thread in #announcements" produces a new top-level message there.

**You want a new post and prefer to start privately.** Use a one-to-one DM. Claude can create new top-level posts only, and each waits until you select **Approve and post**. The DM is also where the personal connectors on your claude.ai account work. Those are separate from the connectors an admin applies to a channel, and Claude uses them inside a channel only for your own tasks after you allow it.

**You only need Claude to read the other channel.** All four starting points work: public channel, private channel, group DM, or one-to-one DM. The exception is a channel or group DM that includes guests, from which reading is unavailable. Private channels and group DMs are read-only toward other channels.

**Check the destination too.**
- It must be a public channel in the same workspace. Slack Connect channels and channels shared across workspaces are always excluded.
- If it includes guests, the **How should Claude work in channels with guests** setting that covers it must be **Full access**.
- Claude must be a member. When asking from a channel, send `/invite @Claude` inside the destination. When asking from a DM, your approval adds Claude.